When should a hotel's pricing assistant pause, and when should it reply at once? Its occupancy forecast takes minutes, and the developer's Python code currently sleeps every time Claude asks to wait.

With async tools on the Claude Messages API, the forecast call gets a `running` result, and Claude calls the `wait` tool when it needs the outcome. Anthropic's example Python loop treats that call in three ways:

- **Only `wait`, with a call running:** it holds the call, meaning that it leaves it unanswered, until a running call finishes or the time limit passes. Then one message carries the wait answer and the late results.
- **Only `wait`, with nothing running:** it answers right away.
- **`wait` together with another tool**, such as a room-rate lookup: it answers every call right away, since a hold would delay the lookup's first result.